A shift lead at a job shop calls the paper that follows each order a "traveler" and calls his area a "cell." He wants reports his crew can read without translating.

In Anthropic's Claude for Manufacturing plugin, the `onboarding` skill captures what a plant calls its join keys (the identifiers shared across systems) and its organizational units, such as job versus work order versus traveler, or cell versus line versus work center. The data-consolidate skill tells Claude to use the plant's words in every output, reading them from the `Vocabulary` line of the `## Plant context` block for the relevant site.

If his plant has no profile yet, the skill says to use the canonical names, state that they are canonical rather than the plant's own, and ask about vocabulary once per session instead of again with each output.